**`updatedInput` in allow results before Claude Code v2.1.207**

`updatedInput` is the field that holds a tool's input in an allow result from the Claude Agent SDK's `canUseTool` approval callback (`updated_input` in Python). Before v2.1.207, Claude Code rejected an allow result that omitted `updatedInput`, and it denied the tool call with a validation error. The tool therefore did not run even though the callback had approved it. This TypeScript result includes the field by passing the callback's `input` argument back:

```typescript
return { behavior: "allow", updatedInput: input };
```